**Couldn't the gateway for Claude Platform on AWS use its own credentials to reach Anthropic? I'd like to leave STS out of my app's role.**

You can't leave it out. The Claude Platform on AWS gateway calls AWS STS as the principal that made the request, so the call runs under your role's identity and permissions. STS returns a JWT, and the gateway forwards that token to Anthropic.

For that reason, every principal that calls the API needs `sts:GetWebIdentityToken` and `sts:TagGetWebIdentityToken`. The authentication method makes no difference: the rule holds for SigV4-signed requests and for API keys. If your role is missing either action, requests fail with a 403 `permission_error` whose message names the denied action, whatever `aws-external-anthropic` actions the role holds.